**Q: Compliance API, generated-file metadata: can creation time, MIME type and size come back null?**

Yes, all three can. They belong to `GeneratedFileRetrieveResponse`, the object that the Claude Compliance API returns from `GET /v1/compliance/apps/chats/generated-files/{claude_gen_file_id}` to describe a file the assistant created via tool use. Each one is provided only when available:

- `created_at` is the file creation timestamp, a string in date-time format or null.
- `mime_type` is the MIME type of the stored file, a string or null.
- `size_bytes` is the size of the stored file in bytes, a number or null.

Code that sorts files by creation time, filters by type or adds up sizes needs to handle the null case for the field it reads.